**Pairing session: two developers read a Claude batch moderation function**

Ines and Tomas are looking at Python code that sends a group of user comments to `claude-haiku-4-5-20251001` through the Claude API in one prompt and asks which ones violate an unsafe category.

**Tomas:** Where do I start with this prompt?

**Ines:** At the top. It opens with "Determine the messages to moderate, based on the unsafe categories outlined below." After that come the comments in `<messages>` tags, then the unsafe categories in `<categories>` tags, one per line. The JSON format for the reply follows, and an "Important Notes" list closes it:

```
Important Notes:
- Remember to analyze every message for a violation.
- Select any number of violations that reasonably apply.
- Do not include markdown formatting or code fences in your response.
```

**Tomas:** The first two are about coverage?

**Ines:** Yes. One tells Claude to check each comment in the group, and the other leaves the count of violations open.

**Tomas:** And the third?

**Ines:** It pairs with the line above the format, "Respond with ONLY a JSON object". Look at what happens to `response`, the result of the API call:

```python
text_block = next(block for block in response.content if block.type == "text")
assessment = json.loads(text_block.text)
return assessment
```

The text is handed directly to `json.loads`, so the prompt asks for JSON with nothing wrapped around it.

**Tomas:** What does `next` pick?

**Ines:** The first block in `response.content` whose `type` is `"text"`. Its `text` attribute gets parsed, and `batch_moderate_messages(messages, unsafe_categories)` returns the entire assessment object to the caller.